**Disconnect on Claude's Home tab in Slack**

**Disconnect** on the Claude app's Home tab is how a Slack user changes which Claude organization their own Claude account is connected to. It matters for Claude Tag's restricted-compliance message, "Claude in Slack is not available for your organization", which in a DM or on the Home tab concerns that connected organization. A user who also belongs to a Claude organization without a restricted compliance configuration can click **Disconnect**, then reconnect with that organization active.